The commerce-builder plugin for Claude Code, from Anthropic's anthropics/commerce-agents repository, loads its skills and its commands the same way: each one loads when a conversation matches its description. A command has a second route, since the user can also type it. While a command runs, it reads the reference repo, which can be the current checkout, a local clone, or a fresh clone. The plugin itself runs no code of its own.